Beta access to Claude Managed Agents involves no application step for developers who use cloud or self-hosted sandboxes. A cloud sandbox is managed by Anthropic, and a self-hosted sandbox runs on the developer's own infrastructure. One organizational condition applies to both kinds: HIPAA readiness must not be enabled for the organization. Credentials and a beta header on each request are still needed, and MCP tunnels and dreaming require a separate access request.